**Briefing for advisors: what "pending" means in an estate and tax brief**

A brief produced by the estate-and-tax-brief skill in Anthropic's Claude for Financial Advisors plugin can contain "— pending [system]" markers. They trace back to the status returned by the `claude-for-financial-advisors:source-extract` subagent that read each system.

Those subagents report rather than judge. Each hands back a filled schema block, having been told not to interpret, match or flag anything, so that the skill's Step 5 comparison works from raw normalized lists on both sides and not from a conclusion that can't be audited.

A pending marker on a field can come from a `PARTIAL` return. The filled fields are used as they arrived, and each gap carries the reason the read gave. The skill does not have Claude re-read to close the gap, since a read ends at `PARTIAL` in only two cases: going further would take a write, and none of the skill's reads writes, or all of its calls returned errors that another attempt would meet again.

The marker can also come from a read that returned `OK` with a mix of answered and failed calls. Filled fields from such a read are never pending. A field marked "— not available ([system] returned an error: …)" is shown as pending along with its error, because a failed call is no evidence of what the system contains.

When a system was not reachable at all, the return is `NOT CONNECTED`, which falls under the Connector Placeholder Convention. The offer of a manual fallback comes from Claude and not from the subagent. Firing the same read again would cost the same and yield the same status, so it is not retried. Connecting the system later in the conversation makes a fresh request.